Explicit confirmation from the owner is required before Claude writes the profit and loss (P&L) narrative or exports the close packet, which are Steps 7–8 of the monthly close. The owner first sees a five-line summary: needs-attention items (uncategorized or unreconciled) resolved, settlement discrepancies, suspicious duplicates, missing receipts, and the payroll cross-check result. The question put to them is "Ready to write the P&L summary and export the close packet?" This checkpoint is the Owner sign-off gate, Step 6 of the month-end-prep skill in Anthropic's Small Business plugin.